**Permission relay in Claude Code channels: the three parts**

A channel is an MCP server that Claude Code runs as a local subprocess and that pushes outside events, such as chat messages, into a session. Channels are in research preview, and Team and Enterprise organizations must enable them explicitly. A two-way channel, one that can also carry messages out, may take on permission relay: when Claude wants to use a tool that needs approval, the prompt is forwarded to a chat app so that a person away from the terminal can answer it.

Relay is built from three pieces. The first is a capability declaration, which tells Claude Code to forward prompts to this server. In TypeScript with `@modelcontextprotocol/sdk`, it sits beside `claude/channel` in the options of the `Server` constructor:

```ts
capabilities: {
  experimental: {
    'claude/channel': {},
    'claude/channel/permission': {},
  },
  tools: {},
},
```

The second piece is a notification handler for `notifications/claude/channel/permission_request`. It is registered after the `Server` is constructed and before `mcp.connect()`. Whenever a permission dialog opens, Claude Code calls it with four fields, `request_id`, `tool_name`, `description` and `input_preview`, and the handler sends a formatted prompt out through the platform's API.

The third piece lives in the code that receives messages from the platform. It recognizes a reply of the form `yes <id>` or `no <id>` and emits a `notifications/claude/channel/permission` verdict rather than passing that text to Claude.

One condition governs the first piece. Whoever can reply through the channel can approve or deny tool use in the session, so the capability belongs only on a channel that authenticates the sender. The server must also be opted in with `--channels` or the development flag.